**First time connecting an AWS role to Claude Tag. Apart from IAM access, is there anything I should work out in advance?**

Work out which AWS service hosts Claude will call. These are the hostnames of the AWS services it needs, and you enter them in the **Allowed AWS hosts** field when you connect the role. For S3 in a single region, for example, they are:

```
s3.us-west-2.amazonaws.com
*.s3.us-west-2.amazonaws.com
```

Both forms appear because a wildcard covers subdomains only, so the second entry doesn't match the plain host, and the AWS CLI and SDKs use both forms for S3. You also need to be an organization Owner or an admin with full Claude Tag management permission, and the AWS account must be in the standard AWS partition.